**Q: I added `--debug` to an `ant` command and redirected with `> log.txt`, but the HTTP details aren't in the file. Where did they go?**

They went to stderr. In the Claude API's `ant` CLI, the global `--debug` flag prints the full HTTP request and the full response on stderr, and the shell's `>` operator captures only stdout. Redirect the error stream to save the trace:

```bash
ant models list --format jsonl --debug 2> debug.log
```

After this runs, `debug.log` holds the request that `ant` sent and the response that came back, while the regular output stays on stdout. Since `--debug` is a global flag, you can attach it to whichever command you're troubleshooting, including ones under the `beta:` prefix.